A group lock in Claude for Government Config, meaning a lock set with **Must use this value** on a directory group's setting, does not keep anyone on that group's settings. If a member also belongs to a higher-priority group that has any configuration, the higher-priority group's settings apply to that person instead, and the lock does not. Only one group's settings apply to any given person.